The manual-entry fallback in Anthropic's regulatory-legal plugin (claude-for-legal repository) lets a user run an item through the system with no feed subscription. Something seen in a legal news service, in a newsletter or received from outside counsel can be pasted in, and the plugin diffs it against the user's policies and tracks any gaps. During setup, the cold-start-interview skill records in the config that manual entry is enabled, using this line:

```markdown
**Manual entry:** Enabled — paste any regulatory development to trigger diff + gap tracking.
```